The Railway plugin is an entry in the Claude plugin marketplace that connects Claude Code to Railway, the platform where a user's apps, databases and infrastructure run. It supplies two things: Railway agent skills and a hosted MCP (Model Context Protocol) server. With them, a developer working in Claude Code can deploy, configure, monitor and troubleshoot apps and infrastructure on Railway.